**Registered in one region, created in another**

Because an Amazon S3 bucket can be registered for Enterprise Frontier Safeguards (EFS, beta) before it exists, the registered location and the real one can end up different. If a team declares `us-east-1` and the bucket is actually somewhere else, the attempt to activate that bucket will fail. To avoid this, choose from the AWS regions that Anthropic supports and enter the bucket's true location in the `region` field of the External Storage `provider_config`.